An organization with several Claude Platform accounts might keep one archive of past conversations and resend them from whichever account is convenient. With Claude Haiku 5.5 output, that fails for part of the content unless the sending account is the original one or is linked to it. The restricted content is the thinking blocks, which work nowhere else. Recording the originating account for each conversation lets the application replay it through that same account.